Edge cases, error handling, integration points, backward compatibility and performance needs are aspects that a feature request can leave underspecified. Anthropic's Feature Development Plugin checks for these gaps by going back over both the request and the findings from codebase exploration. The step of the `/feature-dev` workflow that does this is Phase 3, titled Clarifying Questions, which aims to resolve every ambiguity.